A Maven build on Java 17 or later gains Anthropic's helpers for converting Model Context Protocol (MCP) tools, prompts and resources by listing a second dependency next to the base SDK:

```xml
<dependency>
    <groupId>com.anthropic</groupId>
    <artifactId>anthropic-java</artifactId>
    <version>3.27.0</version>
</dependency>
<dependency>
    <groupId>com.anthropic</groupId>
    <artifactId>anthropic-java-mcp</artifactId>
    <version>3.27.0</version>
</dependency>
```

Gradle users write `implementation("com.anthropic:anthropic-java:3.27.0")` plus `implementation("com.anthropic:anthropic-java-mcp:3.27.0")`. The base dependency stays in either build, since the client-side MCP helpers are packaged apart from it in `anthropic-java-mcp`.